**Ending async calls: optional for the API, important for Claude**

Ending an async tool call is never a requirement of the Claude API, and an application may stop work on a conversation with a call still open. The cost appears later. If that conversation is sent again, the most recent result for the call still says `running`, and Claude might wait for a result that nobody will ever send. An application that can't deliver the real outcome avoids this by closing the call with a `failed` result in `messages`.